**Q: There are a few of us building a SaaS product on AWS, none of us a security specialist, and I worry about one tenant seeing another's data. Which skill in the AWS Startups Solution Architecture plugin is for this?**

Look at multi-tenant-isolation. The plugin's Claude marketplace listing says the skill is for designing or fixing tenant isolation for a multi-tenant SaaS on AWS, so it applies to a new design as well as to an existing one that needs repair. The team it describes is one with no dedicated security engineer that must make a cross-tenant leak structurally impossible. The plugin's overall description also speaks of isolation enforced in IAM rather than application code.